**On Windows I have a copy of git sitting in the folder I'm working from, but Claude Code still fails with `Command 'git' not found or is in an unsafe location (current directory)` when I add a plugin marketplace. Why?**

Claude Code searches your `PATH` for `git` and won't run a copy it finds only in the current directory, so that local copy doesn't count. The full message is `Failed to clone marketplace repository: Command 'git' not found or is in an unsafe location (current directory)`. To fix it:

1. Install Git for Windows, which should put `git` on your `PATH`.
2. Start a new terminal so it picks up the changed `PATH`.
3. Run `git --version` and check that a version is printed.
4. Repeat the `marketplace add` command.